**The `--prune` flag: archive or delete**

`--prune` tells `ant apply` (`ant` CLI 1.30.0 or later) to remove Claude API resources that no longer have a file in the project.

```bash
ant apply --prune
```

A skill is deleted. Every other kind is archived. Without the flag, a deleted file produces only a warning and its resource stays. The flag also cleans up after a rename: a new file name declares a new resource, and the resource created from the old name remains until you prune.